**Handover note for whoever inherits our Argo CD Application for the MCP tunnel stack**

You now own a Claude Enterprise MCP tunnel stack that Argo CD deploys. These are the behaviors to learn before your first sync.

A full sync does more than update the tunnel pods: it also runs the chart's setup component, every time. Only two conditions prevent that run. One is `setup.skip` set to `true` in the chart values, and the other is an install that uses its own server certificate.

To find the certificates that the setup component produced, look for a Secret whose name matches the Argo CD Application. An Application called `mcp-tunnel` has its certificates in a Secret called `mcp-tunnel`.

Next, find out who creates the certificates for this install, because routine syncs differ by the answer.

*If it was set up with a setup token,* don't go looking for the token before a sync. The component stops making API calls after its first successful run, so every later sync works with no token present.

*If it uses our own certificate authority (CA),* the values should already contain these lines, added after the first sync and followed by a second sync:

```yaml
setup:
  skip: true
```

An own-CA install also has a second Secret, the one that holds the CA. You won't find it among the Application's manifests, and you shouldn't add it there. Argo CD could remove it during a prune or a cascading delete if the manifests included it.